**Questions and answers on budgets for scheduled deployments**

These answers cover Claude Managed Agents, a beta that needs the `managed-agents-2026-04-01` header. A scheduled deployment creates one agent session per cron firing, and a budget caps what a session can cost.

*What does the budget look like?*
It is the same object that a session accepts:

```json
{"type": "limit", "max_list_cost": {"amount": "500", "currency": "USD"}}
```

`amount` is a string counted in cents, so `"500"` means $5, not $500. `USD` is the only currency.

*Is the cap shared by all runs of the deployment?*
The deployment's cap is copied onto each session at the moment it fires. From then on, that session behaves exactly like any other budgeted session.

*I created the deployment without a budget. Must I recreate it?*
There is no need. A deployment accepts `budget` on update as well as on create. These update rules differ from a session's, so experience with session budgets does not carry over here.

*How is a budget removed?*
Send `budget: null` in a deployment update, which clears it.

*Is removal permanent?*
It is reversible. A cleared deployment budget can be added back in a later update.

*I raised the cap from `"500"` to `"1500"`. Why is tonight's session still limited to $5?*
That session was already running when the update landed. A budget change on the deployment takes effect from the next fired session, and sessions in progress keep the cap that they were created with. The next firing gets $15.

*Can the running session's cap be changed at all?*
Yes, through that session's own session update. Editing the deployment never reaches back into it.